`added_at` is a read-only String attribute of the `anthropic_organization_user` data source in the Anthropic Terraform provider, which is in public beta. The schema describes it as an "RFC 3339 datetime string indicating when the User joined the Organization." It sits beside four other read-only attributes: `email`, `id`, `name` and `role`.

```hcl
output "joined" {
  value = data.anthropic_organization_user.example.added_at
}
```